To cut alert noise, Ingrid, an operations lead at an energy company, plans to keep one headcount alarm for her Claude Code session machines and delete the two rules about polling. A machine in trouble, she reasons, will drop out of the count.

That assumption doesn't hold in a Claude Code self-hosted environment, a public beta on Team and Enterprise plans. `ClaudeRunnersBelowFloor`, the Prometheus alert for fixed fleets, counts registered, scraped runners, which are the processes that execute sessions. It still counts a runner that can't poll. Ingrid should keep two sample alerts loaded alongside it, both warnings that wait 2 minutes:

```yaml
- alert: ClaudeRunnerPollStale
  expr: claude_code_self_hosted_runner_last_poll_age_seconds > 60
  for: 2m
  labels: {severity: warning}
- alert: ClaudeRunnerPollErrors
  expr: sum by (pod) (rate(claude_code_self_hosted_runner_poll_errors_total[5m])) > 0
  for: 2m
  labels: {severity: warning}
```

The first catches a runner that has not polled in over 60 seconds, and the second catches failing PollWork calls.